"Best practices for prompt engineering for 2026," an Anthropic article on claude.com, gives a plain account of prompt engineering at its most basic level: it is modifying the query passed to a large language model (LLM). Often the modification is simply extra information placed in the query before the actual request. According to the article, the secret to a great and effective prompt is knowing which information is the right information to share.